**Connecting Claude to a remote MCP server from an individual plan**

A Pro or Max subscriber who wants Claude to use a remote Model Context Protocol (MCP) server needs the provider's documented URL in full, with any path kept, as in https://example.com/mcp. After that URL is entered and "Continue" is clicked, Claude proposes a name for the connectors list and a sign-in method. Review both before clicking "Add." This sequence starts on the connectors page, where clicking "+ Add" offers the entry called "Add custom connector."